**To compare two models fairly in Claude Managed Agents, I want the same effort level on both. Is changing only the model ID in the session override enough?**

No, you need to restate the effort as well. In Claude Managed Agents (beta), the agent's `effort` is part of its `model` object, and a `model` override in `agent_with_overrides` replaces that object as a whole. An override such as `{"id": "claude-sonnet-5-6"}` leaves the agent's effort setting behind, so the session runs at that model's default effort level.

For a like-for-like comparison, put `effort` inside the override's `model` object, next to `id`. Choose a level that the overriding model supports, since an unsupported level makes the request fail with a 400 error. The C# and Go SDKs name these fields `Model` and `Effort`.